# Worked example: a managed MCP server that signs in through the broker

A team deploys Claude Desktop on 3P to Windows and macOS laptops that are already prepared for brokered sign-in. Its managed MCP server authenticates with Microsoft Entra ID, and the team wants that sign-in handled by the OS identity broker, the operating system's native Microsoft sign-in component. Suppose the app registration's Application (client) ID is `11111111-2222-3333-4444-555555555555`.

**The server entry.** The switch is `authFlow` inside the entry's `oauth` object. With `broker` selected, that object must also carry `tenantId`, `clientId` and `scope`. The rest of the entry is omitted here, and capitals mark placeholders.

```json
{
  "oauth": {
    "authFlow": "broker",
    "tenantId": "TENANT_ID",
    "clientId": "11111111-2222-3333-4444-555555555555",
    "scope": "SCOPE"
  }
}
```

**The redirect URIs.** Both platforms are in use, so the team adds two URIs under **Authentication**, on the **Mobile and desktop applications** platform:

```
ms-appx-web://Microsoft.AAD.BrokerPlugin/11111111-2222-3333-4444-555555555555
msauth.com.anthropic.claudefordesktop://auth
```

The first is for Windows and ends in the registration's own client ID. The second is for macOS and is a fixed string, entered exactly as shown. The registration also needs **Allow public client flows** set to **Yes**.

**The result.** A user sees the operating system's account picker, selects or signs in to a work account, and the broker issues the token. No browser appears, and the password never passes through Claude Desktop.

**A related connector.** The local Microsoft 365 connector also signs in to Entra through the broker, and it opens the system browser when the broker is unavailable. On Claude Desktop 1.49585.0 or later, the team can set `microsoftAuthBroker` to `required` so that the connector's sign-in fails in that situation.